Suppose a developer defining a Claude Managed Agents agent has three pieces of information: instructions for the model, a sentence saying what the agent is, and a custom label such as an owning team. The instructions are the system prompt and go in the `system` string. The sentence fits the `description` string. The label becomes a key-value pair in the `metadata` object, which takes arbitrary pairs. None of the three fields is required.

```json
{
  "name": "Test fixer",
  "model": "claude-opus-5-5",
  "system": "Fix failing tests.",
  "description": "Repairs broken test suites",
  "metadata": {"owner": "platform"}
}
```